**Q: Jaime DeLanghe's background at Slack?**

Jaime DeLanghe joined Slack in 2017 to work on search and machine learning, and she is now the company's Chief Product Officer. Her mission on arrival was to turn workplace conversation into institutional knowledge. According to Anthropic's article "Turning conversation into knowledge: how Slack builds human-agent teams," she has believed from the start that reaching this goal depends on people working in the open. In practice that means keeping conversations, decisions and work in progress in channels that anyone at the company can read and search.